**Briefing for Advisory Teams: Pipeline Work and Redtail Tools in the Orion Plugin for Claude**

*Who it is for.* Orion built its Claude plugin for advisors, advisory teams and operations staff who would rather spend their time advising than assembling information. Orion's position is that these users can ask Claude directly, in place of pulling reports, cross-referencing systems and rebuilding context ahead of each client touchpoint.

*What it offers on business opportunities.* One of the plugin's uses is a read on the opportunity pipeline. According to Orion, it shows where opportunities stand, what has stalled and what is close, and it comes with a prioritized list of the prospects and clients worth contacting next.

*How the tools divide.* The plugin lists 19 tools in all. Nine carry the prefix `orion_connect_` and belong to Orion Connect, Orion's portfolio accounting solution. Ten carry the prefix `redtail_` and belong to Redtail, Orion's CRM.

*The ten Redtail tools, grouped by the record in each name.*

- Opportunities: `redtail_search_opportunities`, `redtail_add_opportunity` and `redtail_list_opportunity_reference_data`.
- Activities: `redtail_search_activities`, `redtail_get_activity`, `redtail_add_activity` and `redtail_list_activity_reference_data`.
- Contacts: `redtail_search_contacts` and `redtail_get_contact`.
- Notes: `redtail_create_note`.

Activities have the most tools in this group, with four. Opportunities follow with three, contacts have two, and notes have one. Reference data tools are listed for activities and for opportunities.